**A 400 right after adding `billing_policy`**

Say a Claude API call worked until you added `billing_policy` to it, and now it returns `400 invalid_request_error` without an error code. One thing to check is the beta opt-in. Linked billing is in beta on the Claude API, and a request that includes a billing policy is rejected unless it opts in, while requests with no billing policy can go without. The beta header to add is `user-profiles-billing-2026-10-01`.